**I'm writing a parser for the Claude Enterprise group list. What does the JSON look like?**

The Admin API's `GET /v1/organizations/rbac_groups` responds with three top-level fields: `data`, `has_more` and `next_page`. The groups are in `data`.

```json
{
  "data": [
    {
      "type": "rbac_group",
      "id": "rbac_group_01UvWxYzAbCdEfGhIjKlMn",
      "name": "Engineering",
      "source_type": "direct",
      "role_ids": ["rbac_role_01CdEfGhIjKlMnOpQrStUv"],
      "created_at": "2026-03-18T10:01:42Z",
      "updated_at": "2026-05-02T08:55:09Z"
    }
  ],
  "has_more": false,
  "next_page": null
}
```

Every entry has the `type` `rbac_group`, an `id` beginning with `rbac_group_`, and a `name`. The `source_type` is `"direct"` for groups your enterprise created and `"scim"` for groups from an identity provider. `role_ids` is an array of role IDs prefixed `rbac_role_`, and `created_at` and `updated_at` are timestamps.